To get a talent market scan done, the chief of staff agent example in Anthropic's claude-cookbooks repository hands the task to a subagent called the recruiter. What the recruiter should scan for is left open in the instruction and marked with the placeholder `$ARGUMENTS`, which represents the scan's subject. The wording is:

```
Use the recruiter subagent to perform a talent market scan for: $ARGUMENTS
```

That instruction belongs to the `talent-scan` command, defined in `claude_agent_sdk/chief_of_staff_agent/.claude/commands/talent-scan.md`.